**Does platform choice change model coverage for GitHub agents?**

Model coverage and release status are the same wherever Claude Managed Agents offers GitHub repository access: beta, for all of the feature's supported models. An agent that clones code and opens pull requests can therefore be built through the Managed Agents API on any of three platforms. Those platforms are Claude Models on Google Cloud (Anthropic managed), Claude Platform on AWS, and the Claude API.